A help-desk vendor tags old support tickets with Claude in bulk. Its Go codebase has a helper that turns each ticket into a `[]anthropic.MessageParam`, and it has served every job so far. Now a developer is moving one job onto a beta feature and plans to reuse the helper unchanged.

These jobs are Message Batches, groups of Messages API requests processed asynchronously. A batch needing a beta feature goes through `client.Beta.Messages.Batches` in the Claude Go SDK, and its message type differs.

In a regular batch, each request's params are a `MessageBatchNewParamsRequestParams` whose `Messages` are `MessageParam` values. In a beta batch, the params are a `BetaMessageBatchNewParamsRequestParams`, and its `Messages` are `BetaMessageParam` values. The developer needs a second version of the ticket helper that produces `BetaMessageParam` values, and can keep the original for non-beta batches.